# The numbers in Anthropic's async tool loop program, and what each one controls

Several numbers appear in Anthropic's example loop for Claude's async tools, a Messages API feature for running slow tool calls in the background on models that support it. Two of them are 10, and they are unrelated.

| Value | Where it appears | What it is |
| --- | --- | --- |
| 10 | `anthropic.Anthropic(max_retries=10)` | How many times the Python client retries a failed request |
| 2 | The SDK default | The retry count that the example replaces |
| 10 | `stop.wait(timeout=10)` | Seconds of stand-in work in the slow tool `run_tests` |
| 600 | `MAX_WAIT_SECONDS = 600` | The `max_wait_seconds` value of the wait tool |
| 9 | .NET 9 or later | A requirement of the C# version only |

The higher retry count keeps a short API overload from ending the loop while a background call is running.

The 10-second timeout belongs to `stop`, a `threading.Event`. If that event is set during the wait, `run_tests` raises `RuntimeError("The test run was stopped.")`.

The 600 goes into the last entry of `tools`:

```python
{"type": "wait_20261101", "name": "wait", "max_wait_seconds": MAX_WAIT_SECONDS}
```

One duration is passed as an argument instead of being fixed. The helper `take_finished(seconds)` uses it as an upper limit on blocking, where `running` is the dictionary of futures for calls in progress:

```python
futures.wait(running.values(), timeout=seconds, return_when=futures.FIRST_COMPLETED)
```

That line returns early once a call finishes. The helper then builds a `tool_result` for each future that is done, stops tracking those calls, and leaves the others running.

For the SDK itself, the requirement is the latest version, in every language. The program also needs a credential that the SDK can find, and on your own computer you get one by signing in with the CLI.